`context.emailAPI.searchWithGmailQuery(query)` is the call that action handlers in the email-agent demo (`anthropics/claude-agent-sdk-demos`) use to find emails. A handler is the async TypeScript function that runs when a user clicks an action in chat, and `context` is the `ActionContext` passed to it. The argument is a Gmail-style query string. The CEO summary template multiplies weeks by 7 to express the window in days:

```typescript
const query = `from:sarah.chen@company.com subject:"Weekly Update" newer_than:${weeksBack * 7}d`;
const emails = await context.emailAPI.searchWithGmailQuery(query);
```

The address `sarah.chen@company.com` is an assumed example that is hard-coded in the template.